# Availability reference: MCP connector

The MCP connector lets Messages API requests on Claude Platform call tools on remote Model Context Protocol (MCP) servers. This entry records its status, platforms, models and retention terms.

**What is its release status?** It is a beta feature, and its beta header is `mcp-client-2026-11-21`. The previous version, identified by `mcp-client-2025-04-04`, has been deprecated.

**Where can it be used?** Microsoft Foundry, Claude Models on Google Cloud (Anthropic managed), Claude Platform on AWS and the Claude API all offer it, in beta in each case.

**Which models work with it?** Twenty model IDs are supported, grouped here by family.

| Family | Supported model IDs |
| --- | --- |
| Fable | `claude-fable-5-2`, `claude-fable-5-1`, `claude-fable-5` |
| Mythos | `claude-mythos-5-2`, `claude-mythos-5-1`, `claude-mythos-5`, `claude-mythos-preview` |
| Opus | `claude-opus-5-6`, `claude-opus-5-5`, `claude-opus-5`, `claude-opus-4-8`, `claude-opus-4-7`, `claude-opus-4-6`, `claude-opus-4-5-20251101` |
| Sonnet | `claude-sonnet-5-6`, `claude-sonnet-5-5`, `claude-sonnet-5`, `claude-sonnet-4-6` |
| Haiku | `claude-haiku-5-5`, `claude-haiku-4-5-20251001` |

Two of these IDs end in a date, `claude-haiku-4-5-20251001` and `claude-opus-4-5-20251101`, and the other eighteen do not.

**Is it covered by zero data retention?** No. The MCP connector is not eligible for zero data retention (ZDR), and the standard retention policy governs its data.